Daniel is the technical writer for a TypeScript backend team. Engineers add and change endpoints, the written reference falls behind, and he hears about it late. He wants an update to start whenever endpoint code changes, without a run for every unrelated pull request.

The solutions guide for Claude Code Action, the GitHub action that runs Claude Code in workflows, includes Documentation Sync on API Changes, meant for keeping docs up to date when API code changes. It relies on a path-specific trigger:

```yaml
name: Sync API Documentation
on:
  pull_request:
    types: [opened, synchronize]
    paths:
      - "src/api/**/*.ts"
      - "src/routes/**/*.ts"
```

The `opened` type covers new pull requests, and `synchronize` covers new commits. The `paths` list ties the workflow to TypeScript files under `src/api` and `src/routes`. The guide's expected output is API documentation automatically updated with code changes.